To study one small area of a dense chart in depth, Claude Fable 5.1 benefits from seeing that area on its own and at a larger size. A tool can provide this view by cutting out the selected region and handing back an enlarged version. Doing so scales test-time compute, meaning the computation used while answering, with image tokens. The tool that does this job is called a crop tool, or image-cropping tool.